Backtesting trading strategies is one of four activities that Revolut LTD.'s plugin brings to Claude, next to checking balances, viewing orders and analyzing markets. Among the plugin's tools are two called `grid_backtest` and `grid_optimize`. Both appear on the Claude marketplace listing for the plugin, which is named Revolut X.